Re-registering the same bucket is the wrong response to a changed default encryption key when the bucket's IAM roles carry fixed names like `anthropic-efs-ingest`. In Enterprise Frontier Safeguards (beta), that kind of Amazon S3 customer-owned storage setup calls for a brand-new bucket created from the setup file. Swapping keys in place is also unsupported for roles that were set up for a single key by Anthropic's CloudFormation template or its Terraform file.